**Q: I assume the Turbooffice plugin for Claude can't send anything out for signature without my say-so. Correct?**

That is correct. Sending paper for signatures is one of four actions in the Turbooffice plugin that wait for your approval. The other three are voiding paper that is already out for signatures, ending an offer, and recording a contract. Keep in mind that the plugin is not read-only: its tools can both read and change your real estate deals in TurboOffice, and they can email your clients and your teammates. The plugin's listing names only those four actions as waiting for approval.